# Reading accepted risks and silent attestations in the Security posture check

Teams that run the Compliance API's daily Security posture check compare each control's entry from the endpoint with the newest attestation activity in their SIEM store. This guide covers three situations that are easy to confuse.

**The risk is stored and the response shows it.** Take `directory_sync_enabled` with a stored `attested` activity valued `accepted_risk`. A response of `failed_check_accepted_risk`, `in_force`, and an `attested_at` equal to the activity's `created_at` is row 1 of the decision table: Match, with nothing to do. A control such as `allowed_invite_domains`, with no stored activity, `status` `descriptive`, and a `null` `attestation`, also needs no action, but for another reason. Rule S4 removes it before any comparison.

**The risk is stored and the response leaves it out.** With `attestation` `null` and a `status` of `passed`, `matches_profile`, or `exceeds_baseline`, the control is in row 9. Store a placeholder, a stand-in record keyed on the control alone, and flag nothing else for the control while it stays open. It closes when a newer activity arrives, when the attestation shows, or when two runs in a row fit another row. If it closes because the attestation shows as `failed_check_accepted_risk`, send it for review once, since the risk is now in effect.

**The activity is missing and the response leaves the attestation out.** On an automatic control, the check cannot detect this. Either the response contains no trace of the attestation, or it shows only `status` `failed`, which looks like the status that the automatic check gives. A run with no mismatches therefore does not prove that the store has every activity for such controls.